**Q: How do I find out what a sandboxed command got blocked from doing when using the Anthropic Sandbox Runtime as a library?**

A: Look up its violations by attribution key. While a command wrapped with `wrapWithSandbox` runs, the Anthropic Sandbox Runtime records the violations it observes, such as seatbelt log lines, seccomp events and proxy denies. It stores them under an attribution key, which by default is the wrapped string itself.

Two functions retrieve them: `annotateStderrWithSandboxFailures(key, stderr)` and `getViolationsForCommand(key)`. Both look violations up by the same key they were stored under. If you left the default in place, pass the command string you wrapped; if you supplied a per-invocation `commandId` when wrapping, pass that id.